"Notes on confidentiality" is the last section of the `matter.md` template in the commercial-legal plugin's matter-workspace skill (anthropics/claude-for-legal). A matter's confidentiality level is standard, heightened or clean-team. For a heightened or clean-team matter, the section describes why the level applies, who may see the matter files, and whether cross-matter context, meaning reading across matter folders, is permissible even if it is globally on. The placeholder reads:

```markdown
[If heightened or clean-team, describe why. Who may see matter files. Whether cross-matter context is permissible even if globally on.]
```